Each Monday, a market analyst has thirty unrelated questions: one on a shipping company, one on battery suppliers, another on a retail chain. Her developer planned to feed them all through one long conversation, but she wants every answer researched from a clean slate.

In the Claude Agent SDK for Python, `query()` fits this job. It creates independent, stateless sessions, meaning that a call carries no memory of earlier ones. It is the right choice in three cases: independent research questions, parallel processing of unrelated tasks, and scenarios that require fresh context each time. The Monday list matches all three.

Her developer should therefore make a separate `query()` call for each question, and can process them in parallel since none depends on another. If one topic later grows into an investigation with follow-ups that build on earlier findings, `ClaudeSDKClient`, which keeps conversation state, is the better tool for that thread.